Create Service Account (`POST /v1/organizations/service_accounts`) in the Claude API authenticates callers with an OAuth access token that carries the `org:admin` scope. There are two ways to get such a token: from a workload identity federation rule, or by logging in with this command:

```bash
ant auth login --scope org:admin
```

Admin API keys are not accepted by this endpoint, which creates service accounts (named non-human workload identities).